Jonas's cluster has ARM nodes, and his team bases every container on Alpine. The runner Dockerfile he started from downloads a binary whose address contains `linux-x64`, which matches neither.

He is building the runner image for a Claude Code self-hosted environment, in public beta on Team and Enterprise plans. The image fetches the `claude` binary from this URL:

```
https://downloads.claude.ai/claude-code-releases/${CLAUDE_CODE_VERSION}/linux-x64/claude
```

The platform segment changes with the target. ARM nodes use `linux-arm64`. Musl-based images such as Alpine use `linux-x64-musl` or `linux-arm64-musl`, and they need extra packages. With Alpine on ARM, Jonas picks `linux-arm64-musl` and adds those packages.

Because this URL is the standard Claude Code release location, he can also verify the downloaded binary against the release's signed manifest.